**Downloads are off, yet files still appear**

Chiara, a systems administrator, switched off file downloads from company servers in Claude Desktop on 3P (third-party). A week later she sees that a document from Microsoft 365 was still saved in a user's session, and she suspects her setting failed.

It did not. `mcpFileDownloadsEnabled` controls saving the files that tools of `http` entries in `managedMcpServers` return, but a file carried inside a tool's answer, as happens with Google Drive or Microsoft 365, is saved whatever value the key has.

If Chiara later turns the key on, recent versions of the app ask before the first file from each server. After that first prompt, tool policy and permission mode decide what happens. The prompt matters because a hostile server can hide instructions in the files Claude reads.